Context Editing lets a Claude API developer influence what is cleared from the context through configuration. Two parts of that configuration are thresholds and a minimum-to-clear setting. What the feature removes is therefore governed by how it has been configured, and a developer who wants different clearing behavior looks at those settings. Clearing also has an effect on the prompt cache, which is worth weighing when choosing values.